**Do I have to know a query language to get anything useful out of Grafana's AI assistant?**

You don't. Grafana's intelligent assistant, which is powered by Claude, lets you extract insights from observability data by asking in natural language. Anthropic's article on the benefits of agentic coding uses it as an example of specialist work opening up to more people. According to the article, this kind of analysis was previously possible only for someone with specialized query language expertise. With the assistant, you phrase the question in ordinary words and Claude constructs the appropriate queries.